**Attaching your own key-value pairs to a Managed Agents session**

A developer may want custom labels on a Claude Managed Agents session (a running agent instance inside an environment), such as a project name. Each session has room for user-provided key-value pairs, up to 8 keys and no more, so a labeling scheme with nine keys does not fit. The session object stores these pairs in its `metadata` field.